A conference speaker is preparing slides on how managers at large firms talk about AI coding assistants. She wants one attributed line from someone who sees such software as more than another item in the developer's kit.

Anthropic's case study on Rakuten's use of Claude Code has a fitting quotation. Manoj Desai, Manager at Rakuten's AI Empowerment Section, said, "Claude Code is not just a tool—it's part of our AI journey." The attribution should carry his name, his title and the company, since the words are his view of Rakuten's experience. For context, Rakuten is a Japanese technology company that is weaving AI throughout its business operations under a strategy it calls "AI-nization." Desai's remark appears where the case study discusses Rakuten's plans to scale Claude Code across its developer organization after successful pilots.